To tell whether a visual on a slide is too small, look for four signs: labels that cannot be read, wide empty areas around the visual, a chart using only a small fraction of the space it has, and an overall "thumbnail" appearance. These four warning signs are the ones named as things to avoid in `formatting-standards.md`, the PowerPoint formatting reference of the pitch-deck skill in the Pitch Agent plugin from Anthropic's anthropics/financial-services repository.